**Tools and Skills in the Claude API**

Tools and Skills solve different problems on the Claude Platform. Tools are about what Claude can do, and Skills are about how you want it done. A tool connects Claude to data and actions, as in "look up this code section" or "send this email." Claude calls the tool, and something else runs. A Skill, a folder of instructions centered on a `SKILL.md` file, instead teaches Claude a procedure to follow.